An operations manager at a growing construction firm uses freee for much more than bookkeeping. He tracks equipment, outside contractors and staff reviews there, and he doubts that a Claude add-on would document anything beyond the ledger.

The official freee plugin for Claude includes a skill called freee-api-skill, which provides detailed API references and usage guides for sixteen areas of freee. They are accounting, HR and labor, invoicing, man-hour management, sales, IT management, fixed assets, receivables management, accounts, outsourcing (contractor) management, surveys, business opening, personnel evaluation, employee master, tax filing, and Sign (electronic contracts).

Checking his needs against that list, the manager finds fixed assets, outsourcing management and personnel evaluation all named. The skill works with freee-mcp and freee-sign-mcp, and he gets it by choosing "Add to Claude" on the plugin's claude.com marketplace listing.